**"We set 6,000 requests per minute and still get 4,000": a conversation about Claude workspace limits**

*I used Claude Platform's Rate Limits API to raise our workspace's `requests_per_minute` to 6,000 on a model group. The call succeeded. Why is nothing faster?*

Look at `org_limit` in the response. That field reports your organization's value for the same limiter type, and here it reads 4,000. A workspace override (a value set on one workspace in place of the inherited organization value) may be higher than the organization's number. The API saves it without complaint, but it enforces whichever of the two is lower.

*Could it just be a delay?*

Changes to workspace limits take effect within about an hour, and the previous values apply until then. Waiting won't help in this case, because 4,000 remains the lower value afterward.

*Then I'll raise the organization's limit with the same API.*

That isn't possible. The Rate Limits API, which is part of the Admin API, reads organization-level limits but cannot change them. Higher organization limits have to be requested separately.

*So what can the API change?*

The Set Workspace Rate Limits endpoint sets or clears one workspace's overrides for one rate limit group. It identifies the group by `rate_limit_id`. In the organization endpoint's response, that is the top-level `id` of the matching entry. The `id` nested inside `group`, which begins with `rlg_`, is a different identifier and isn't the one to pass. Setting workspace limits is not available on Claude Platform on AWS.

*Do I need code for a one-off edit?*

No. Open the Rate limits page in the Claude Console, pick the workspace in the **Workspace** dropdown menu, and click **Edit** next to a model.